A legal-tech startup reviews merger contracts that run to hundreds of thousands of tokens. Its engineer wrote a splitter that cuts each deal file into small slices, assuming that very long prompts cost more per token.

If price is the splitter's only purpose, it is unnecessary on the right models. On the Claude API, Claude 4.6 and later models (except Claude Haiku 5.5) and Claude Mythos Preview include the full 1M token context window at standard pricing. A request of 900k tokens is charged the same per-token rate as one of 9k tokens.

The discounts carry over as well. Prompt caching, which reuses previously processed parts of a prompt, and batch processing, the Batch API's asynchronous mode at 50 percent off, apply at their standard rates across the whole window. The engineer can send an entire deal file to Claude Sonnet 4.6 with no long-context premium.